**Mixed entry formats need no bookkeeping from you**

Older and newer events in your Access Transparency transparency log (beta) can commit to different field sets. Verification handles this without a lookup table: the candidate entries for an event are reconstructed, and a match between any one of them and the inclusion proof is enough. What you must keep current is Anthropic's verifier, `axt-verify`, so that it can reconstruct the latest format being written to your log. The marker that distinguishes the formats sits in an entry's first byte and is called the leaf version.